**Beginner here. My Claude Managed Agents agent tried to delete a reports folder and this came back. Can someone translate?**

```json
{
  "type": "agent.tool_use",
  "name": "bash",
  "input": { "command": "rm -rf /workspace/reports" },
  "evaluated_permission": "deny",
  "evaluation": {
    "type": "auto",
    "evaluated_permission": { "type": "deny", "reason_code": "high_risk" }
  }
}
```

The agent asked the `bash` tool to run `rm -rf /workspace/reports`, and the server refused. In `evaluation`, the type `auto` names the policy under which the server evaluates each call. The nested `deny` with `reason_code: "high_risk"` records that the server assessed this call as high-risk. The command did not run. The agent receives an error tool result saying that permission to use the tool was denied, the session keeps running, and your client cannot override the denial.